A board-game publisher is spinning up a group to build a rules-lookup assistant. The group needs its own space on the Claude API and GitHub Actions deploys, and the platform lead refuses to hand out another secret to store.

The Anthropic Terraform provider covers this with a pattern based on `organization/federated-ci` in the `anthropics/terraform-provider-anthropic` repository. It takes five resources:

- `anthropic_workspace` creates the group's workspace.
- `anthropic_service_account` creates the CI identity.
- `anthropic_workspace_service_account` gives that identity the developer role in the workspace.
- `anthropic_federation_issuer` registers GitHub's OIDC issuer.
- `anthropic_federation_rule` decides which workflow runs may act as the account.

Issuer and rule together let the workflows act as the service account while no credential is stored. The lead applies the configuration after `ant auth login --profile admin --scope org:admin`.